"Unverified until confirmed" is the status that the Claude for Manufacturing plugin gives to lot-level information about what left or entered a plant running Infor M3. Lots currently on hand and lots attached to work orders can be read from M3. The calls for shipments and for receipts, however, leave one thing out of their output, and that is the lot on the shipment or receipt.